**While our agent was paused I took away a tool that it had abused. Twelve sessions are still open. What do I do about those before lifting the pause? We run Claude Managed Agents self-hosted.**

Handle each of the twelve separately, because an existing session keeps the tools that it started with. Editing the agent's tools left all of them unchanged, so they still have the tool you removed.

There are two options per session. You can update the session's tools while the agent's status is `paused`. Or you can archive the session, which can't be undone and can cost it `/workspace`, so follow all the steps for stopping the sandbox and copy the files first.